An agency director is nervous about letting an assistant touch client ad accounts. His worry is specific: a junior employee types a loose request, and an unfinished campaign starts spending a client's money before anyone has reviewed it.

Two safeguards in the listing for the Windsor.ai plugin in the Claude marketplace address that worry. First, the listing states that Claude asks the user to confirm each change before it runs, so a request to edit a budget or publish a post waits for approval. Second, it states that new campaigns, ad sets and ads are created paused.

Under those rules, the junior employee who asks for a new campaign must confirm the change, and what gets created is still paused afterward. The paused default is stated for new campaigns, ad sets and ads, while the confirmation step is stated for each change.